After lowering the effort level on a Claude-powered product-description writer, a developer sees the eval score dip a little and the cost drop. She catches herself deciding, with the numbers in view, that the dip is probably acceptable.

The quality-band gate exists for this decision. It is one of three adoption gates in an eval-driven cost-reduction search on Claude, alongside cost margin and mechanism. It requires the candidate's held-out score to fall within a named band of the incumbent's score, where the incumbent is the configuration currently in place. The band has to be stated before running.

She should name the tolerated distance from the incumbent first, then run the candidate on held-out cases. The split that picks winners each round is a selection set, not a holdout. A score outside the band rejects the effort cut however much money it saves.